During code review, Jun objects to a teammate's Model Context Protocol (MCP) client change. The client accepts a login response in which the server identifies itself, although the server's metadata never announced that ability. To Jun this looks like weaker security.

MCP proposal SEP-2468 (created 2026-03-25, Final) argues that it is not. The issuer that the client recorded always comes from a metadata document already validated per RFC 8414 §3.3, so a received issuer (`iss`) value is checked against an authentic baseline. Mismatches are still always rejected. The only difference from discarding is that a matching `iss` is accepted.

Discarding has a cost as well. Authorization servers often begin emitting `iss` before their metadata sets `authorization_response_iss_parameter_supported`, and discarding during that window would reject legitimate flows with no security benefit. Jun can confirm today's rule in the current MCP specification.